**Sending version and beta values when listing federation issuers**

A request that lists federation issuers on the Claude API can carry a version string and a set of beta values, and neither is required. The version string, such as `2026-10-21`, goes in the `anthropic-version` header. Beta values, typed as an array of AnthropicBeta, go in the `anthropic-beta` header. Both are optional headers of the beta List Federation Issuers endpoint, whose method and path are `GET /v1/organizations/federation_issuers`.